**Deciding which Patchstack skill to use: `setup` or `next`**

Claude's marketplace lists a plugin called Patchstack, which connects JS/Node projects to Patchstack. The plugin includes two skills, `setup` and `next`, and the choice between them depends on how far a project has come.

*Case 1: Patchstack has not been set up in the project.* Choose `setup`. This skill sets up Patchstack in the current JS/Node project. It does three things: it checks the project's packages for known vulnerabilities, it adds runtime protection, and it gives the person one link to connect their Patchstack account.

*Case 2: setup has been run and the person wants to know what remains.* Choose `next`. Its job is to say where the project's Patchstack setup stands and to give the one thing to do now. The plugin's listing places this skill after Patchstack setup and gives short replies as cues for it, including "done", "next" and "what now?".

*A short example.* A developer working in a Node project has not yet set up Patchstack there, so `setup` applies, and the developer receives a link for connecting a Patchstack account. Later the developer types "what now?". That phrase is one of the listed cues for `next`, which states the current status of the setup and names a single action to take.

The plugin's page is claude.com/marketplace/plugins/patchstack, where an "Add to Claude" link appears alongside the descriptions of both skills.